**How does Claude know a Skill exists if the instructions aren't loaded? Feels like a chicken-and-egg problem.**

The description solves it. A skill is a folder containing a `SKILL.md` file with task-specific instructions. By default, the skill's description sits in Claude's context, while the full file does not. Claude reads the complete `SKILL.md` only when the task calls for it. Imagine an agent with one skill for writing release announcements and another for triaging bug reports: both descriptions are present from the start, and a bug report prompts Claude to read just the triage file. Skills therefore fit instructions that should load only when relevant, and they keep the fixed context small.